Ibrahim manages a hotel front desk and wants an AI agent to draft replies to guest complaints the way his best staff do. He has finished the header fields of his file and is now searching for the mandatory template for the rest.

No such template exists. In an Agent Skills `SKILL.md` file, the Markdown body after the YAML frontmatter contains the skill instructions and has no format restrictions; he can write whatever helps agents perform the task effectively. Three sections are recommended: step-by-step instructions, examples of inputs and outputs, and common edge cases. Ibrahim outlines his body accordingly:

```markdown
## Steps
1. Thank the guest and restate the problem.

## Examples
A noise complaint and the reply we sent.

## Edge cases
The guest has already checked out.
```